`mcp_authentication_failed_error` on the very first fix in the Sentry autofix quickstart for Claude Managed Agents has two possible causes, shared with `sentry-login` printing `validation status invalid`. The URL on the stored credential may not match the one in `agent.yaml`, or the Sentry organization may reject the user-bound MCP OAuth token through SSO enforcement or a similar policy. The URLs are the thing to check first. When they match, signing in again will not help, and the quickstart's README covers the case under "Known limitations".